Four sessions was all it took for a simple learnings file of API quirks and debugging insights to fail, by the account of Twilio's Michael Carpenter. He holds that a system for capturing knowledge must involve less friction than the discipline it stands in for. In his Claude Code project, the Feature Factory, the replacement was a set of hooks that write suggestions into a file readable by Claude, with auto-clearing once the documentation is really updated. Carpenter calls this design a "documentation flywheel."